**Moving a Slack workspace to another Claude organization deletes its Claude data**

Re-pairing a Slack workspace requires a disconnect first, and that step permanently erases the workspace's Claude data, including memory, channel configurations, sessions, and routines set up in its channels. If you go ahead, identify which Claude organization currently holds the workspace. An Owner there removes it under **Connected workspaces** on their **Slack** page. Next, send `@Claude connect` in Slack to get a fresh pairing code and redeem it on your setup page. This procedure clears the Claude Tag error saying the workspace is already connected to a different organization.